Suppose an agent built on the Claude API needs several tools to finish one job, and both response time and token count are growing. One remedy is to have Claude invoke those tools from inside sandboxed code execution. Anthropic offered this approach in beta starting November 24, 2025, and requests no longer needed a beta header for it as of February 17, 2026. Its name is programmatic tool calling.